Before discussing how AI disrupts a curriculum, an educator gives Claude three things: the transcripts of the teaching AI Fluency course, a description of their teaching and disciplinary context, and notice that the goal is a position paper setting out their view of AI's impact. Either a new conversation or one carried over from earlier lessons will work. These steps make up the setup for the Claude Academy exercise "Exploring AI's Impact on Your Curriculum".